An issue-triage tool written in Python sends "Summarize the open issues" to a session and wants that step visible inside its own OpenTelemetry trace. Session calls in the Anthropic Python SDK, which live under the `client.beta` namespace, support this through placement alone. Open the application's span, then call `client.beta.sessions.events.send` with `session.id` and the events before the block ends.

```python
from opentelemetry import trace

tracer = trace.get_tracer("my-service")
events = [
    {"type": "user.message", "content": [{"type": "text", "text": "Summarize the open issues"}]}
]

with tracer.start_as_current_span("summarize_issues"):
    client.beta.sessions.events.send(session.id, events=events)
```